A help desk analyst collects tickets from developers who can't remove plugins, and wants a way to sort them. Each Claude Code message starts with `"<plugin>" was not uninstalled:`, and when it names a settings file, the middle part gives one of four causes:

- `it is still switched on in <file>, although the settings change reported no error`: the write seemed to succeed, but the entry remained.
- `it is still switched on in <file>, and the settings change failed (<error>)`: saving failed, with the reason in parentheses.
- `<file> is there and could not be read`: the file can't be read as settings, for example invalid JSON.
- `<file> (not read: it is on a network path or is a link to one, or could not be checked)`: the project or local settings file, or its `.claude` folder, links to a network location, or the path couldn't be examined.